**Version and machine policy requirements for WSL Code sessions in Claude Desktop**

When Claude Desktop refuses a WSL Code session on a device where `allowedWorkspaceFolders` (the filesystem sandbox setting) is set, check the version first: releases earlier than 19.28495.1 refuse all WSL sessions in that state. Next, consider where the folder list came from. A list delivered by the Enterprise Admin Console or by a bootstrap server brings an extra requirement in machine policy (`HKLM`), which has to hold the value `false` for the key `disableWslSessions`.